**Debugging a payload that was never wrong**

A résumé-feedback site gets an HTTP 500 from the Claude API on a few submissions. Suspecting odd characters in the uploaded text, the developer spends an evening stripping bullets and emoji, without finding any pattern.

Invalid request format or parameters produce a 400, so the input cleanup targets the wrong problem. A 500 Internal Server Error, with error type `api_error`, comes from a temporary Anthropic service issue or a bug in API processing, and it is retryable.

The fix is to retry with exponential backoff, lengthening the pause after each failed attempt. The Anthropic SDKs do this automatically for 5xx errors, with a default of `max_retries=2`; code that makes raw HTTP calls needs its own backoff. If the 500s persist after retries, the next step is to check status.anthropic.com.